**Preloading skills into a subagent (Claude Agent SDK)**

A subagent can reach a skill in two ways: by invoking it through the Skill tool, or by having it already in context at startup. The second way requires naming the skill in the `skills` list of the agent's `AgentDefinition`. Preloading stops after 32 distinct names, counted from the start of the list, so order matters in a long list. Skills you never list stay invocable via the Skill tool. This TypeScript example uses placeholder skill names:

```typescript
"database-migration": {
  description: "Handles database migrations.",
  prompt: "You plan and check migrations.",
  skills: ["first-skill", "second-skill"]
}
```